**Q: I've got `using Anthropic.Models.Messages;` at the top of my file already. Doesn't that cover the Claude Batch API types too?**

It doesn't. The Anthropic C# SDK puts Batch API types in a separate, nested namespace, `Anthropic.Models.Messages.Batches`, and in C# importing a parent namespace doesn't bring in the types of a nested one. Add a second directive:

```csharp
using Anthropic.Models.Messages;         // non-beta request/response types
using Anthropic.Models.Messages.Batches; // Batch API types
```

Your existing line keeps supplying types such as `MessageCreateParams`, `Model` and `UserMessageParam`. The new one supplies the types for the Batch API. Note the full path: `Batches` sits beneath `Models.Messages`.